A revenue operations manager at a furniture wholesaler runs most of her company's customer work through HubSpot: the contact records, the email sends, the sales pipeline and the support tickets. She wants Claude to have help for that whole spread of work, rather than for one narrow report.

HubSpot Skills - Automations.app, a plugin listed in the Claude marketplace, is aimed at that range. It provides Agent Skills for HubSpot CRM (the customer relationship management records), lifecycle stages, audience segmentation, marketing email, campaigns, workflows, sales pipelines, Service Hub tickets, and revenue reporting. Her mix of marketing, sales and support duties falls inside that list.

To get it, she opens the listing at https://claude.com/marketplace/plugins/hubspot-skills-automations-app and selects "Add to Claude". The included skills carry names such as hubspot-crm-data-quality and hubspot-deals-and-forecast.